**Pre-launch review for a Claude customer service chatbot**

Use these questions before releasing a support bot built on the Claude API, such as Anthropic's example insurance assistant on `claude-opus-5-6`.

**Has the prompt been evaluated systematically?** A prompt often needs testing and optimization before it is fit for production. Judge readiness with a process that uses both quantitative and qualitative methods. Base a strong empirical evaluation on the success criteria defined for the bot, and use it to optimize the prompts.

**Which deployment risks have been considered?** Review misuse, queries outside the bot's scope and inappropriate responses. Anthropic describes Claude as inherently resilient to all three, and additional guardrails, meaning controls on the bot's input and output, strengthen the deployment further.

**Is there a defense against jailbreaks?** In a jailbreak, a user exploits model vulnerabilities to obtain inappropriate content. Confirm that methods such as harmlessness screens and input validation are in place.

**Does the persona hold?** Read long, complicated conversations and look for changes of style or moments out of character. Increasing output consistency is the measure that prevents them.

**Can the agent commit the company to anything?** It should not make promises or accept agreements that it has no authority to make.

**Do competitors come up?** A competitor mention filter keeps other companies' products and services out of the replies and preserves brand focus.

**Is personal data leaving in responses?** Remove personally identifiable information (PII) from the output unless it is both explicitly required and authorized.